**Telling Claude about a parking garage's own function**

A parking operator has a backend call that counts free spaces, and its developer wants `claude-haiku-5-5` to use it when drivers ask. She is unsure what the Claude Messages API needs to know about the function.

A user-defined tool definition in the top-level `tools` parameter carries that information. Its `name` must match the regex `^[a-zA-Z0-9_-]{1,128}$`. The `description` is detailed plain text on what the tool does, when to use it and how it behaves. The `input_schema` is a JSON Schema object defining the expected parameters. The optional `input_examples` is an array of example input objects that show Claude how to use the tool.

```json
{
  "name": "count_free_spaces",
  "description": "Returns the number of free spaces in one garage right now. Use it when a driver asks about current availability. It does not return prices or opening hours.",
  "input_schema": {
    "type": "object",
    "properties": {
      "garage": {"type": "string", "description": "The garage name, e.g. Riverside"}
    },
    "required": ["garage"]
  },
  "input_examples": [{"garage": "Riverside"}]
}
```